**Forced tool use: models that reject it**

Forced tool use means sending `tool_choice: {"type": "any"}` or `tool_choice: {"type": "tool", "name": "..."}` in a Claude API request. Models that don't support it reject both forms with a 400 `invalid_request_error`:

```text
tool_choice: type "tool" and "any" are not supported for this model.
```

The rejection also happens on the token counting endpoint. The `tool_choice` types these models do accept are `auto`, which is the default, and `none`.